**Q: I run sales ops. What checks apply before and after Claude writes to Common Room, and what if the record is already there?**

The Common Room account-research skill tells Claude to ask before every write and to show what will be written: the records, the fields and values, and any segment. Before creating a segment, Claude looks for an existing one with commonroom_list_objects. Afterward it reports what was saved and anything that was rejected, with the reason.

Contacts and organizations in Common Room upsert. That means saving one that already exists updates the existing record, so review the fields and values Claude shows before you approve.